The planning step in a Claude Code workflow comes after Claude has read the relevant files and before implementation. In this step you ask Claude to think through the problem and create a plan. You also tell it specifically not to write any code yet, so that it concentrates on the approach and the steps needed instead of jumping straight to implementation.